**Can I promise users an answer once fallbacks are on?**

*Product wants to remove our "couldn't help with that" screen. The argument: Claude Opus 4.8 backs up Claude Fable 5.2 now, so something always comes back. True?*

No, keep the screen. The beta `fallbacks` parameter on the Claude API gives a policy-declined request another run on a fallback model, and that model is able to refuse as well. When the final response has `stop_reason: "refusal"`, every model in the fallback chain declined.

For a `claude-fable-5-2` request with `fallbacks: [{ model: "claude-opus-4-8" }]`, your TypeScript code still needs this branch:

```typescript
if (response.stop_reason === "refusal") {
  console.log("The whole fallback chain refused.");
}
```

The `stop_details` object on the response holds the refusal's `category` and `explanation`.